Attestation is the term that claude.ai Security posture uses for a statement, recorded by a person, of how the organization stands on a control (one recommended setting or practice). It does not come from a check. Attestations are not limited to controls that Anthropic is unable to read: most controls can carry one, and that includes automatic controls, regardless of what their automatic check found.